`output_config.format` is how a Claude API developer uses Structured Outputs, one of the platform's advanced features. Structured Outputs enforces a schema. The feature also involves a grammar, which is compiled and cached, so someone learning the setting has three topics to cover: its usage, schema enforcement, and grammar compilation and caching.